**Once I reconnect to a Claude Managed Agents session from Go, history is only for deduplication, right? Anything old is already dealt with?**

No. The history can hold work that is still waiting on you. An `ask` event is a tool call paused for your decision, identified in the Go SDK's beta API by `EvaluatedPermission` being `anthropic.BetaManagedAgentsAgentEvaluatedPermissionAsk`. If a listed `ask` has no confirmation and no result, your client must still answer it, just as it answers paused calls on the live stream. Since a deduplicating loop skips IDs found in history, handle these calls deliberately. Send a confirmation, where `pausedID` holds the paused event's ID:

```go
_, err := client.Beta.Sessions.Events.Send(ctx, session.ID, anthropic.BetaSessionEventSendParams{
    Events: []anthropic.BetaManagedAgentsEventParamsUnion{{
        OfUserToolConfirmation: &anthropic.BetaManagedAgentsUserToolConfirmationEventParams{
            ToolUseID: pausedID,
            Result:    anthropic.BetaManagedAgentsUserToolConfirmationEventParamsResultDeny,
        },
    }},
})
```

Use the `...ResultAllow` constant to approve, and deny when unattended.